**Beginner question: the Compliance API told me something about tags not being readable. Did I send a bad request?**

That response is a 503 of type `overloaded_error` from the local session endpoints, which cover sessions run on users' machines. It means the API cannot read a session's tags:

```text
The tags of one or more sessions can't be read right now. Try again after the number of seconds in the `Retry-After` header.
```

Retry the request with exponential backoff, and never wait less than the number of seconds in the `retry-after` response header. Keep your `page` cursor where it was rather than advancing it. If the error returns across separate runs, contact your Anthropic representative and include the `request-id` header.